An orchestra librarian's desktop app, built in C#, has Claude pull lengthy programme notes from an archive. The developer hunts for a place to adjust what the archive returned, perhaps tagging it for caching, before it joins the conversation.

No such place exists in the C# SDK's tool runner (beta), the helper that executes tools when Claude calls them. It constructs the `tool_result` block internally and provides no hook to alter it. Modifying a result before it is appended, including adding `cache_control` for prompt caching, is not currently supported.

Error content is something the tool can control. Throwing `BetaToolError` from inside the tool body makes the runner produce a `tool_result` with `is_error: true` and the supplied text:

```csharp
catch (HttpRequestException ex)
{
    throw new BetaToolError($"Archive unavailable: {ex.Message}");
}
```

The librarian's app can thus decide what Claude reads when the archive lookup fails.